**Q: Which config key turns `/resume` on or off for SSH hosts?**

There isn't one. Resuming a Claude Code session saved on an SSH host has no configuration key of its own in Claude Desktop on Amazon Bedrock. Users get it when Claude Desktop updates to 6.28899.6 or later, wherever its conditions hold. Those conditions include a Linux or macOS host that `sshHostAllowlist` allows, a device that sends requests straight to Amazon Bedrock (`inferenceProvider` is `bedrock` or `mantle`, with no proxy or gateway address), `sshHostProgramsPreinstalled` unset or `false`, a credential for the engine on the host, host managed settings (if any) that hold the session to Amazon Bedrock, and a saved session that ran wholly on Amazon Bedrock.